Several times a day, a support lead at a bicycle rental company gets questions from colleagues about how their payment provider, Mollie, works. Each time she leaves her work, opens help articles and hunts for the right page. She would like an AI agent that can look these things up when asked.

Mollie's plugin in the Claude marketplace addresses this. Its listing says that the Mollie MCP server, which turns the Mollie API into a toolkit for AI agents, can instantly search Mollie's documentation and support library to give accurate answers on demand. The words about speed and accuracy are the listing's own. Because the same server also handles payments, subscriptions and account data, according to the listing, the lookup sits beside those tools in one plugin. She adds it from the Mollie page on claude.com with the "Add to Claude" link.